**Q: I'm new as a customer admin and things keep piling up waiting for my sign-off. Does EULER for Partner Managers have anything that tells me what to tackle first?**

Look at `pending-approvals-triage`, a skill included in the EULER for Partner Managers plugin on the Claude marketplace. It uses EULER MCP tools to build a worklist of everything awaiting a customer admin's approval, prioritized and sorted by age. Three kinds of item go on the list: partner applications, pending referrals and pending deal registrations. The result is a single ordered worklist of what is waiting, which suits the plugin's audience of partner-relationship managers in customer-admin scope.